**Q: Claude's drafts keep breaking a couple of my style rules. I've been wrestling with the same giant prompt for days. What else can I try?**

Switch to a two-step chaining approach, where two requests to Claude run in sequence.

**Step 1:** Send your initial prompt and accept that the first result might not be perfect. Claude generates the content, which might violate some of your constraints.

**Step 2:** Make a follow-up request that focuses specifically on fixing the issues. Provide the content Claude just wrote, along with targeted revision instructions.

For an article, those instructions might tell Claude to remove emojis, remove any place where the author is identified as an AI, and replace unprofessional writing.